The Code Review Plugin in Anthropic's claude-plugins-official repository treats six kinds of findings as false positives and filters them from its pull request reviews:

- pre-existing issues not introduced in the PR
- code that looks like a bug but isn't
- pedantic nitpicks
- issues linters will catch
- general quality issues, unless they are covered in CLAUDE.md, the repository's guideline files
- issues with lint ignore comments